**Q: Say the user gets created but the meeting call fails. The Zoom plugin's `provisionUserWithMeeting` deletes the orphaned user automatically, right?**

A: No. In that function from the Zoom plugin's "User and Meeting Creation Chain" use case (Anthropic's knowledge-work-plugins repository), the deletion is commented out and marked as optional. On failure the function logs the message and returns `success: false` with the error message:

```javascript
// Cleanup: If user was created but meeting failed, optionally delete user
// await deleteUser(user.id, accessToken);

return {
  success: false,
  error: error.message
};
```

When everything works, it returns `success: true` with a `user` object (`id`, `email`, `name`) and a `meeting` object (`id`, `topic`, `join_url`, `start_url`, `start_time`).